"Always allow" in Desktop, IDE and SDK hosts behaves differently as of Claude Code 2.1.325. A rule alone is now offered only when saving that rule would allow the same command again. The change comes with a warning for automation: a scheduled task that relied on such a rule can now wait for the user.